`StringEquals` and `ArnLike` are the two conditions on the encrypt and decrypt statement of the sample KMS key policy for customer-managed encryption keys (CMEK) on Claude Platform on AWS:

```json
"Condition": {
  "StringEquals": {
    "kms:EncryptionContext:anthropic:compartment_uuid": ["<COMPARTMENT_UUID>"]
  },
  "ArnLike": {
    "aws:SourceArn": "arn:aws:aws-external-anthropic:*:<AWS_ACCOUNT_ID>:workspace/*"
  }
}
```

Put the workspace's compartment ID in place of `<COMPARTMENT_UUID>`, and the ID of the AWS account hosting your organization in place of `<AWS_ACCOUNT_ID>`. The `kms:DescribeKey` statement carries the `ArnLike` condition alone.